**rfq-to-quote when Fusion is not connected**

The `rfq-to-quote` skill in the Claude for Manufacturing plugin does not depend on a Fusion connection to finish a quote. Step 7, the design step, normally builds an internal model of the customer's part so the plant can estimate how long it takes to make. Without Fusion, that step changes shape and records the fact in one line on the internal sheet: "Fusion not connected — no model built." The chain carries on past step 7, and it still stops at Gate 3, where an estimator has to confirm what hours will be derived from.